**Claude Code in Action (Claude Academy course)**

Claude Code in Action is a course on Claude Academy, found at academy.claude.com/courses/claude-code-in-action. It teaches developers to run Claude Code past the quick task, in long sessions with little supervision, and to trust the result. The material falls into four parts: steering the work, configuring Claude, automating repeat work, and verifying and sharing what comes back.